**One answer, three consequences: how the goal steers a hill-climb**

A hill-climb is a loop that improves a Claude-powered app against a fixed eval: run the eval, read the failures, change the code or prompt, and run again. In the `/claude-api hillclimb` workflow, the first planning question concerns the goal, and it comes even before the question of which part of the app may be edited. The ordering exists because the loop acts differently depending on the answer.

The options are drawn from what the eval already measures, meaning its recorded metrics and its perf fields (performance measurements such as cost and latency). Four kinds are offered. The loop can raise the headline metric, which is the recommended choice for a new eval whose score has obvious room. It can reduce cost per request or reduce latency, in both cases keeping the headline metric within noise of baseline. Or it can move the app to another model and recover the headline metric there.

Whichever is chosen settles three things:

1. **Primary target.** The analyzer, which reads transcripts and proposes changes, is pointed at this metric every round.
2. **Stopping condition.** The rule for ending the loop is phrased against this metric.
3. **Guardrails.** Each remaining recorded metric becomes a constraint. It may not regress outside noise, and the loop makes no attempt to improve it.

Cost and latency goals carry one extra requirement. The state file `_state.json` must list `cost_usd` (for cost) or `latency_s` (for latency) in `perf_fields`. This holds even when that field was passed over as a display column during build-eval, the earlier step in which the eval was constructed.